After losing a prep period to a dead link, a civics teacher wants citations he can trust. The `k12-lesson-plan-creation` skill in the GitHub repository anthropics/k12-teacher-skills sets strict rules for how Claude cites the two sources in a social studies lesson.

If Claude has web search, it is to confirm a source before using it. A citation includes a full URL only when Claude verified that it resolves during that session. Otherwise the citation names the archive and collection and nothing more. Call numbers and catalog IDs follow the same rule and appear only when verified. The teacher should also not expect procurement details, search tips or alternate locations, which the skill tells Claude to leave out on the grounds that they don't help a teacher mid-prep.